Dana is writing a small client application that talks to a colleague's MCP server. She has planned a layer of glue code to turn whatever the server's templates return into something Claude can accept, because she assumes she will receive raw material that needs assembling.

That layer is unnecessary for MCP prompts. A prompt on an MCP server defines a set of user and assistant messages. When Dana's client requests a prompt, the server answers with a list of messages, and that list can be sent straight to Claude. A document-formatting prompt named "format", for instance, returns a list holding one message with the role "user". Her client asks for the prompt, supplies any required parameter such as a document id, and forwards the returned messages.